So that three versions of one lesson phase can be compared, the Below, At and Above descriptions are placed next to each other and kept to roughly 25 words apiece. Stacking them as three consecutive multi-sentence paragraphs is not allowed. Longer asides get similar treatment: deployment guidance, confer prompts and misconception watch-fors that exceed one sentence become separate notes instead of being buried in a paragraph. Both requirements come from the density rules in Anthropic's `k12-lesson-differentiation` skill, published in the k12-teacher-skills repository.